An IT administrator at an insurance broker is asked to set up a litigation tool for the legal team and wants to know whether email and scheduling must be wired up first. With the `litigation-legal` plugin from Anthropic's anthropics/claude-for-legal repository, neither is mandatory.

Several of the plugin's features reference Gmail and scheduled-tasks integrations. These require MCP (Model Context Protocol) servers configured in the user's environment, and they are not bundled with the plugin. The plugin still runs end-to-end without either one, because the integrations are additive. Without them, outputs are written to files for manual sending.

One point she should pass on to the lawyers concerns timing: no automatic scheduling is shipped. The plugin's README advises setting a recurring calendar reminder to invoke the weekly commands.